ITPM and OTPM, the organization's standard input and output tokens-per-minute limits, keep applying inside Claude Managed Agents (beta): model inference that happens within a session consumes them. They are not what governs calls to the Managed Agents endpoints themselves. Those calls count against per-organization requests-per-minute (RPM) limits, which are separate from the Messages API token limits. A Managed Agents workload is therefore subject to both kinds of limit.